**Consumer data retention for Claude Code**

Consumer data retention covers Claude Code users on the Free, Pro, Max, and Ultra plans, and its length follows the user's model improvement preference. Users who allow their data to be used for model improvement have a 5-year retention period, which supports model development and safety improvements. Users who do not allow it have a 30-day retention period. The preference can be changed at any time at claude.ai/settings/data-privacy-controls.